A response file, in Enterprise Frontier Safeguards (beta), tells Anthropic that your team investigated a Safety Case and what it found. It's the way to respond without the Safety Cases API. In Amazon S3, write it to `review-responses/<case_id>.json`. In Google Cloud Storage, the path is `<organization ID>/review-responses/<case_id>.json`. The ID in the file name is the Safety Case's `id`, which starts with `rvc_`, and it must be the same as the `case_id` field inside the file.